**Questions and answers: working with beta resources in the `ant` CLI**

*Which Claude API resources need the `beta:` prefix in the Anthropic CLI?*
Agents, sessions, environments, deployments, vaults and memory stores do. A typical call is `ant beta:agents retrieve --agent-id agent_01...`.

*Do I pass `anthropic-beta` myself?*
No, `ant` sends the appropriate value for these resources. Reach for `--beta <header>` only to replace it.

*How do I read a session's events in a script?*
Add the `events` subresource after a colon and ask for `jsonl`:

```sh
ant beta:sessions:events list --session-id session_01... --format jsonl
```

*Why not `yaml` for that script?*
Release 2.17.0 of `ant` alters how lists and streams print in `yaml`, turning them into one YAML list. The format to rely on in scripts is `jsonl`.

*Is `yaml` still useful for streams?*
It is the format for following a live `stream` by eye. Combine the command with `--format yaml`, omit `-r` (the flag that prints strings unquoted), and each event displays as it comes in.

*What does the CLI offer for a self-hosted environment?*
Its work queue is driven and monitored with `ant beta:worker poll`, `ant beta:worker run`, `ant beta:environments:work stats` and `ant beta:environments:work stop`.

*Can I see the headers that `ant` sends?*
Add `--debug`, which prints the HTTP exchange to stderr. A short fixed list of request headers, among them `Authorization`, `X-Api-Key` and `Cookie`, is masked. Bodies print whole, vault secrets included, so inspect the log before passing it on.